**Our shared throttle for Admin API calls is tuned to the Admin API's rate limit. Will it cover Claude Academy enrollments too?**

Not reliably. `GET /v1/organizations/academy/enrollments` has a limit of its own besides the Admin API's rate limit, so a throttle built only for the general limit can still let through too many requests. When your organization sends too many, the endpoint answers with a 429.

Two changes handle it. First, send one request at a time to this endpoint instead of running several at once. Second, when a 429 arrives, read the `retry-after` header, wait that number of seconds, and then try again. The header gives the wait in seconds, so use its value instead of a fixed delay.